**Telling your own tools from MCP tools in a trace**

The origin of a tool determines its span name in Claude's OpenTelemetry tracing, which is in beta and has three tool span kinds. A tool supplied by a Model Context Protocol (MCP) server, whether the Claude SDK's MCP helpers ran it or the Claude API's MCP connector did, is recorded as `anthropic.mcp_tool_use <name>`. A tool you wrote yourself that an SDK tool runner executed, such as the Python SDK's `client.beta.messages.tool_runner()`, appears among SDK spans only, under the name `anthropic.custom_tool_use <name>`.